Swapping out the tool definitions that Claude's beta tool runner (the SDK helper for automatic tool loops) already sent can make the following request fail with a 400 error. So can rewording the system prompt or altering a past message. The failure is possible whether or not you requested thinking. The cause is that thinking blocks located after the edit become invalid, which happens on models with preserved thinking.